**One script, two possible uses**

Sometimes a Skill author wants extracted fields, and sometimes the author wants Claude to understand how extraction is done. For the first goal, the Agent Skill's instructions say "Run `analyze_form.py` to extract fields," which calls for execution. For the second, they say "See `analyze_form.py` for the extraction algorithm," which directs Claude to treat the code as reading material. Stating which of the two is wanted for each bundled script is called making execution intent clear.